# Self-check quiz: controlling how much work Claude does

Answer each Claude API question before reading the solution.

**1. A service wants replies with no thinking. How can it tell whether a given Claude model allows that?**

It can check through the Models API. The thinking configuration for each model is at `https://platform.claude.com/docs/en/build-with-claude/thinking.md`.

**2. How many ways exist to change effort after a conversation has begun?**

Two. They are explained at `https://platform.claude.com/docs/en/build-with-claude/effort.md`, which is also where to compare effort levels, weigh cost against quality and see how effort interacts with thinking.

**3. Which two elements form a per-message effort request?**

A system message and a beta header. The position of the message is constrained, and the feature has errors and restrictions of its own. `https://platform.claude.com/docs/en/build-with-claude/effort-per-message.md` gives the required position, the moment a change takes effect, how long it holds and the supporting platforms and models.

**4. An agent should know its allowance and pace its work to it. Which feature fits?**

Task budgets. On a supported model, the budget is visible to the model, which paces itself accordingly.

**5. What should be looked up before shipping the feature from question 4?**

Four things, all at `https://platform.claude.com/docs/en/build-with-claude/task-budgets.md`: whether the model is supported, which beta header to send, what the budget counts and the behavior once the budget is exhausted.